# Replay Theater: A Mod That Watches Edits

Claude Code mods are plugins with a hooks module that can change what Claude Code does and draw their own interface, such as a pane with buttons or a line above the prompt. Replay Theater is one such mod, kept in the folder `claude-code/mods/replay-theater` of the GitHub repository anthropics/claude-code-playground. It lets a user step through the file edits Claude made in the last turn, one diff at a time. The repository shares it as an example of a mod that records tool calls without changing them and then offers a pane with buttons for reviewing them. It is shared as-is and is not an official Anthropic product.

The mod works in two phases. During a turn, it records every file edit Claude makes through the Edit, Write and MultiEdit tool calls, keeping the file and the text before and after. Its README states that Replay Theater only watches: an edit is never blocked, changed or delayed.

Review comes second. Once a turn with file edits ends, a single line appears above the prompt with the number of edits and a button:

```text
▶ Replay: 5 edits (press r)  [ Replay ]
```

Opening the replay brings up a pane that presents one edit at a time. Each step lists the file, the tool, a count of added and removed lines, and a short diff in red and green. A strip of numbered cells represents all the steps, with the current one highlighted, and the header gives the position in a form like "step 2 of 5". Three buttons, Prev, Next and Close, move through the steps.